# Timeline: one week around enabling Plugin security scanning

This timeline follows an imagined Claude Enterprise organization. Its members use custom Agent Skills, which are directories of instructions and optional scripts for Claude.

**Monday.** A member uploads a chart-formatting Skill in claude.ai. Scanning is off, so nothing inspects it automatically.

**Tuesday.** An admin opens **Organization settings** in claude.ai, goes to the **Policy settings** page (https://claude.ai/admin-settings/plugins/policy), and enables **Plugin security scanning**. Monday's Skill isn't covered, because scanning applies to Skills that members upload or edit afterward in claude.ai or Claude Cowork.

**Wednesday morning.** A member uploads a report Skill in Cowork and can't use it yet. An unfinished scan blocks a Skill. The scan is looking for signs of malicious behavior, among them hidden code execution, movement of your data to an outside service, and instructions that tamper with Claude's safeguards.

**Wednesday afternoon.** The report Skill passes with a warning. It can be used, with a caution notice in front of it.

**Thursday.** A different upload fails and is blocked. Some failed Skills can be allowed by an organization owner or by a member whose custom role can manage **Libraries**.

**Friday.** A developer adds a Skill from the Claude Console. No scan runs, since Skills sent through the Claude API's Skills API (`/v1/skills`) are excluded, Console uploads included.

Every Skill in this week still needs the manual review checklist, which scanning complements and doesn't replace. One more exclusion sits outside the timeline: organizations with certain data handling configurations, such as customer-managed encryption keys (CMEK), zero data retention (ZDR), or HIPAA readiness, aren't scanned. Where the feature is available, turn it on.